Before feeding an audio file into a Zoom meeting as a virtual microphone, check three properties. The sample rate should be 8000, 16000, 32000, 44100 or 48000 Hz, the channel count should be 1 (mono) or 2 (stereo), and each sample should be a signed 16-bit little-endian value. The Zoom plugin's Windows Meeting SDK guide on sending raw data (anthropics/knowledge-work-plugins) gives these as the required format, which it labels PCM 16-bit.